A restaurant owner has written to Devon's support desk four times about failed online orders, and the latest message is furious. Devon's usual friendly template would likely make things worse.

The `/draft-response` skill in Anthropic's customer-support plugin lists "Frustrated or Escalated Customer" as its own relationship stage, alongside new and established customers, and calls for four adjustments:

- Extra empathy and acknowledgment
- Urgency in response times
- Concrete action plans with specific commitments
- Shorter feedback loops

These follow one of the skill's core principles, matching the customer's energy: "If they're frustrated, be empathetic first." When Devon runs `/draft-response` and describes the history, Claude considers the relationship stage and how long the customer has been waiting. Its quality checks also confirm that the draft makes no commitments beyond what is authorized.